A security engineer at a game studio sets limits on MCP servers in the managed configuration of Claude Desktop on 3P, the third-party deployment. Testing on a programmer's machine, she finds that Claude Code ignores her new limits. The studio's tools team had already deployed Claude Code managed settings to the same machines.

That overlap is the likely cause. For three Claude Desktop keys, Claude Code managed settings usually win unless `parentSettingsBehavior: merge` is set:

- `allowedPluginMcpServers` (since 2.2553.0), the URL patterns of remote servers that plugins can connect
- `deniedPluginMcpServers` (since 2.16120.0), the URL patterns that plugins cannot connect
- `strictPluginOnlyCustomization` (since 19.56994.0), which with `["mcp"]` stops the servers that users and repositories add to Claude Code

Before relying on any of these keys, she checks whether the devices carry Claude Code managed settings and whether `parentSettingsBehavior: merge` is in place.